Someone who wants their claude.ai conversations and projects inside Claude Desktop on third-party (3P) can either let the app pull them after a claude.ai sign-in or export them by hand and pick the downloaded file. Signing in is the recommended choice. Both options appear in step 1, named **Chats**, of the **Import from Claude** wizard, which opens from **Settings > Import & export** once an administrator has turned import on. Neither option works for members of a HIPAA-ready organization, because member data export can't be enabled there, and setting `allowedOrganizationUuids` under `claudeAiImport` removes the file option.